**Field names, please: what goes in the body when my auth server accepts a grant from Claude Managed Agents?**

The example success response to a workload authorization grant (the short-lived JWT that Anthropic sends for an agent; beta, available by request) is JSON with four fields:

```json
{
  "access_token": "eyJhbGciOiJSUzI1NiIs...",
  "token_type": "Bearer",
  "expires_in": 300,
  "scope": "tickets:read"
}
```

`access_token` holds the bearer token, with its audience restricted to the request's `resource` value. `token_type` is `"Bearer"`. `expires_in` is 300 in this example and should always be present, since Anthropic uses it to renew the token before expiry. `scope` is `"tickets:read"` here. A refresh token is absent on purpose: don't issue one.